The post-send checklist is a second file that the `/demand-draft` skill in Anthropic's litigation-legal plugin writes for each demand letter:

```
~/.claude/plugins/config/claude-for-legal/litigation-legal/demand-letters/[slug]/checklist.md
```

It has four parts: pre-send, send mechanics, after send, and the materiality call. As an internal file it carries the work-product header set in the plugin config. The outgoing letter is different: the version sent to the counterparty must not include the `PRIVILEGED & CONFIDENTIAL — ATTORNEY WORK PRODUCT` header.